**Design note: a plugin host that discovers tools at run time**

Our host loads plugins while Claude conversations are in progress, on models with preserved thinking. The Claude API's prefix check rejects thinking whose preceding `system`, `tools`, or messages have changed, so tool registration must avoid edits that count as changes.

**Preferred path.** Where the platform takes the beta header `inline-tools-2026-09-15`, a new plugin tool is announced in a system message. Its `content` array holds a `tool_addition` block whose `tool` has type `tool_definition`, with `name`, `description`, and `input_schema` under `definition`. A tool whose schema was revised uses the same path. For a tool that was already declared, the block's `tool` has type `tool_reference` and only a `name`. Both kinds of block can share one message.

**Fallback path.** On platforms without that header, the host appends the newly discovered tool to the end of `tools` with `defer_loading: true`, then offers it by name, sending the beta header `mid-conversation-tool-changes-2026-07-01`.

**Why the fallback is safe.** Neither Claude's context nor the prefix check includes a deferred tool until a message or a tool search result mentions it. During that window, adding, updating, or removing the entry is not a change. Once it has been referenced, the host freezes the entry. The host also never flips `defer_loading` on an existing tool, since switching it in either direction is a change to `tools`.

**Invariant.** Every request includes one or more tools without deferral. A tool list in which everything is deferred can draw a 400 error that mentions `defer_loading`.